Claude Haiku 5.5, Claude Opus 4.5 and later Opus models, Claude Sonnet 4.6 and later Sonnet models, and Claude Fable and Claude Mythos models keep all thinking turns by default. This matters for the Claude API's beta advisor tool, where a `clear_thinking` setting (context editing) with a `keep` value other than `"all"` shifts the advisor model's quoted transcript and causes advisor-side cache misses. Without an explicit `clear_thinking` configuration, these models do not trigger those misses.